**Q: JIT provisioning, multiple IdPs in Claude. Whose group mappings set a user's role?**

Those of the identity provider the person last signed in through. With just-in-time (JIT) provisioning under a Claude parent organization that has several identity providers, the most recent sign-in determines which provider's mappings apply. If someone's latest sign-in went through Microsoft Entra, the Entra group-to-role mappings set the role. Child organization admins choose JIT under **User provisioning** in their admin settings and pick the identity provider for each mapping. Multiple identity providers are a beta feature for parent organizations enrolled in centralized management, on Enterprise plans and Claude Platform.